**Q: `external_key` says `required_specific` in my Workspace Policy event. So `external_key_ids` is the complete list of keys a Workspace can use, right?**

Not quite. In the Compliance API feed (`GET /v1/compliance/activities`), an `org_workspace_policy_updated` activity whose `external_key` has type `required_specific` can include an `external_key_ids` array of strings. That array holds, in order, the tagged IDs of the customer-managed keys a Workspace may use that are not bound to a user profile.

```json
{
  "type": "required_specific",
  "external_key_ids": ["<tagged key ID>"]
}
```

Under `required_specific`, a Workspace that retains inference data must use either a listed key or a key bound to its user profile. Keys bound to a user profile are not in the array, so a Workspace can satisfy the policy with a key that isn't listed there. The array itself is optional.